A Go or C# developer who wants an agent to write programs that run many agents looks in the agent's `Multiagent` block for `Workflows`. Outside those two languages, the same names are lowercase: `multiagent` and `workflows`. That one setting switches on, or switches off, the Claude Managed Agents beta feature called dynamic workflows, which lets the agent author such programs and begin workflow runs that execute them.